Dele is a freelance consultant whose three current clients each organize their Go code differently. One has a single module, another keeps several modules together in one workspace, and the third still has a project laid out under GOPATH. He would like language-aware help in Claude Code for all three and worries that a tool might handle only one layout.

The Go LSP (gopls) plugin covers each case. This plugin from the Claude plugin marketplace integrates gopls, the official Go language server, into Claude Code, and it supports Go modules, multi-module workspaces and GOPATH modes. The first client's project falls under Go modules, the second client's under multi-module workspaces, and the third client's under GOPATH mode. Dele can therefore use the same plugin for all three engagements.